A contractor has finished a six-week project for a marketing agency, and the account manager wants him taken out of the workspace that he was using. She asks the agency's developer which request does that.

The answer in the Claude API is Delete Workspace Member, one of the five operations of the organization Workspace Members resource. It uses the DELETE method on the path for a single member:

```
DELETE /v1/organizations/workspaces/{workspace_id}/members/{user_id}
```

The developer fills `{workspace_id}` with the ID of the project's workspace and `{user_id}` with the contractor's ID. This path is shared with two other operations, Get Workspace Member (GET) and Update Workspace Member (POST), so the DELETE method is what makes the request a removal.